**What time should I schedule a nightly pull of yesterday's Claude usage so that it's complete?**

Let the response tell you rather than the clock. Data in the beta Usage and Cost Analytics API typically lands within 4 hours but can take up to 24, so a job that runs just after midnight may read a partial day.

Every response from `/v1/organizations/analytics/usage` and `/v1/organizations/analytics/cost` carries `data_refreshed_at`, which marks where complete data ends. For stable results, set `ending_at` at or before a `data_refreshed_at` value you have already seen. If that value hasn't reached the end of yesterday, run the job again later. Closed months can still be revised, so use the invoice for billed amounts.